**Go SDK, Claude Managed Agents. I'm looking for token counts on the event that says a model call began, and they aren't listed. Wrong event?**

Yes, look at the closing event instead. Each model inference call in a Claude Managed Agents session (the product is in beta) is marked at both ends. `span.model_request_start` tells you that the call has started, and `span.model_request_end` tells you that it has completed. The token counts come with the second one.

In Go, read the `ModelUsage` field of `span.model_request_end`. C# uses the same spelling. Java and PHP call the field `modelUsage`, and its base name is `model_usage`.